Long-running Google Cloud jobs outlast their credentials when they reach the Claude API through Workload Identity Federation. A Google identity token lasts about 1 hour, and the access token it is traded for lasts the number of seconds in `expires_in`. A shell script running past `expires_in` needs its own timer to refresh and perform the exchange again. Code built on an Anthropic SDK gets renewal ahead of expiry automatically by supplying a token provider, such as `identity_token_provider` in Python.